**Does `BetaMessageParam::with()` complain if I set `outputConfig` on a user message?**

*PHP here. I assumed any beta message could carry it, same as `clearAt`.*

That assumption is out of date, and the value won't reach the message. In the Claude PHP SDK for API version `2026-10-21`, only the beta system message class, `BetaSystemMessageParam`, has `clearAt` and `outputConfig`. Pass either one to `BetaMessageParam::with()` for a user or assistant message and the method drops it. Set these two on system messages only.

The enum for `clearAt` moved along with the field: replace `BetaMessageParam\ClearAt` with `BetaSystemMessageParam\ClearAt`. The beta classes live in the `Anthropic\Beta\Messages` namespace.